September 22, 2026 is the launch date of Opus 5.5, and that launch led Anthropic to revise a set of published cost and performance figures. Several benchmarks that had originally covered Opus 5 and Sonnet 5 were run again to incorporate or highlight the newer model. The figures belong to "Reducing cost and improving performance with Claude Platform", an Anthropic article originally published on September 8, 2026.